**Scheduling identity setup for Claude Enterprise**

Ingrid, an identity engineer, wants staff to sign in to their Claude Enterprise organization with company credentials and to have accounts provisioned from the company directory. She has one afternoon set aside.

Single sign-on (SSO) and SCIM provisioning, which syncs users from an identity provider, fit the goal, but the afternoon may be too short:

- **Domain verification (DNS):** allow 24–48 hours for DNS changes to propagate globally, though many changes take effect within 10 minutes.
- **SCIM provisioning sync:** Microsoft Entra ID pushes changes approximately every 40 minutes, and Okta syncs more frequently.

Ingrid should make the DNS change a day or two early. She should also warn colleagues, because turning on SSO forces existing users to log out and log back in.